One helper method for "describe this file to the agent" is what a moving company's developer hopes to write. Inventory lists arrive sometimes before a Claude agent run begins and sometimes during it.

A single helper works, because the Anthropic Java SDK uses the same class in both cases for Claude Managed Agents (beta): `BetaManagedAgentsFileResourceParams`, from `com.anthropic.models.beta.sessions`. What changes is the wrapping.

```java
var fileParams = BetaManagedAgentsFileResourceParams.builder()
    .fileId(file.id())
    .mountPath("/data.csv")
    .build();

// At creation: passed directly
var session = client.beta().sessions().create(SessionCreateParams.builder()
    .agent(agent.id())
    .environmentId(environment.id())
    .asyncTools(BetaManagedAgentsSessionAsyncToolsEnabledParams.builder().build())
    .addResource(fileParams)
    .build());

// On an open session: wrapped
client.beta().sessions().resources().add(session.id(), ResourceAddParams.builder()
    .betaManagedAgentsFileResourceParams(BetaManagedAgentsFileResourceParams.builder()
        .fileId(lateFile.id())
        .build())
    .build());
```

For a new session, the object goes straight into `.addResource(...)`. For a running one, it sits inside `ResourceAddParams`, which comes from the separate package `com.anthropic.models.beta.sessions.resources`. Here `file` and `lateFile` are results of `client.beta().files().upload(...)`.